The owner of a small vineyard-management startup asks for a one-line change: point the agent that fills in harvest records at Claude Opus 5.6. The agent currently drives a desktop program with Claude Opus 4.6 and the beta `computer_20251124` computer use tool.

Swapping the model name alone won't work. Claude Opus 5.6 accepts the `computer_toolset_20260801` toolset but not the earlier tool versions, so an integration built on `computer_20251124` or `computer_20250124` has to be upgraded before the switch. The migration changes are applied together, among them removing the beta header, rewriting the `tools` entry, handling every `tool_use` block in a turn, adding `"toolset_name": "computer"` to results and resizing screenshots in the application.

Staying put is also valid. An older integration keeps running unchanged on the models listed for its version, and Claude Opus 4.6 is listed for `computer_20251124`.